For a Santa rule that keeps allowing Claude Desktop on third-party (3P) to run chats, tasks, and Code sessions on Macs through each version update, create a `TEAMID` allow rule with the value `Q6L2SF6YDW`. That value is the Team ID of Anthropic PBC. It is carried, together with the Signing ID `com.anthropic.claude-code`, by the notarized, Developer ID signed binary that does this work for the app: the agent helper.